A fraud investigator who wants to examine several identifiers together, such as an email address, a phone number and an IP address, can do that work inside Claude. The investigator can retrieve risk signals and reason codes and then have Claude analyze and explain what was found. The marketplace listing that provides this is the Trustfull connector, which carries the Trustfull platform's fraud intelligence and risk assessments into Claude.